**Proposal Assessment: "Fine-Tune Claude on Our Seed Catalog"**

**The request.** A seed wholesaler's sales director proposes fine-tuning Claude through the Claude API so that an assistant can quote this season's varieties and point to the catalog page behind each answer.

**What fine-tuning would do.** Fine-tuning continues the training of a pretrained language model with additional data, and the model begins to represent and mimic the patterns and characteristics found there. That makes it useful for adapting a model to a particular domain, task or writing style. It also calls for careful thought about the data chosen, and about how performance and biases might shift as a result.

**Availability.** The Claude API does not offer fine-tuning at present. If the director still wishes to explore it, the route is a conversation with the company's Anthropic contact. Claude is also no bare language model: it arrives already fine-tuned as a helpful assistant.

**Fit of the alternative.** Retrieval augmented generation (RAG) hands the model retrieved documents along with the query. Its typical strengths line up with the request:

| Need in the proposal | Kind of task RAG suits |
|---|---|
| This season's varieties | Up-to-date information |
| Seed and growing details | Domain-specific knowledge |
| Catalog page references | Explicit citation of sources |

RAG grounds replies in evidence from outside the training data, which lessens reliance on memorization and improves factual accuracy.

**Risk.** RAG is as effective as its knowledge base and its retrieval allow. An outdated catalog entry, or a retrieval step that returns tomato pages for a question on peppers, would weaken the answers.

**Recommendation.** Build a RAG assistant on the Claude API, and assign an owner for catalog quality and for checking the relevance of what gets retrieved.